**Worked example: reviewing tasks with Things (AppleScript)**

Things (AppleScript) is an extension for Claude Desktop whose marketplace listing says that tasks in the Things task manager can be created, managed and organized directly from Claude conversations. Its stated features cover creating to-dos, projects, areas and tags and managing the task workflow. The extension exposes tools, meaning named operations. This example matches the steps of an imagined weekly review to tools by their names, since names are all that the listing supplies.

1. The user begins by asking what is sitting in the inbox. The tool named for that is `get_inbox`.
2. Next comes the schedule. For today's items the match is `get_today`, and for what lies ahead it is `get_upcoming`.
3. The user asks about the anytime and someday lists, which correspond to `get_anytime` and `get_someday`.
4. A look at the logbook points to `get_logbook`, and a check of the trash points to `get_trash`.
5. One task about renewing a library card has not turned up, so the user asks for a search. Three search tools exist: `search_todos`, `search_advanced` and `search_items`. The listing does not explain how they differ.
6. For showing a particular item, the extension has a tool called `show_item`.

Steps 1 to 4 touch seven retrieval tools, all beginning with `get_`. Steps 5 and 6 cover the three search tools and the single show tool.